**Right neighborhood, wrong pixel**

When a desktop agent using Claude's computer use tool clicks just beside a control, three questions narrow the cause. Was the image stretched or squeezed during resizing? Then resize while preserving the aspect ratio. Did the capture start at 4K or higher and lose detail on the way down? Then capture at lower DPI or crop to the region that matters. Is the control simply very small? Claude can inspect the area at full resolution if your environment implements the `zoom` member of `computer_toolset_20260801` and it stays enabled.